How long should the tuning go on? A ski resort's developer asks this before improving a trail-conditions chatbot that uses the Claude API and already has an eval, a fixed set of scored test cases. The worry is an open-ended process that keeps spending.

The `/claude-api hillclimb` workflow repeats a loop of running the eval, reading failures, changing the codebase and running again. That loop has two natural end conditions: the score stops moving, or the budget runs out. These do not take the decision away from the developer. How many rounds to run and when to stop are the user's call, and the agent running the workflow is to ask rather than assume, proposing a concrete default with each question. The developer can end the loop earlier, for example when the chatbot is good enough for the season's opening.